**Reference sheet: the Jedify plugin for Claude**

**Where it is listed:** Jedify appears in the Claude marketplace at claude.com/marketplace/plugins/jedify, with an "Add to Claude" option.

**How it is described:** The tagline offers users and their AI agents business context that is both governed and live, so that their reasoning and actions rest on the organization's trusted data, definitions and knowledge.

**What "live" refers to:** According to the listing, the context stays synchronized as the organization's data and business logic change. Jedify claims that this helps agents deliver results that are more accurate, consistent and trustworthy, across analytical workflows and agentic workflows.

**Tools:** The plugin lists 16 tools. The grouping below follows only the words in the tool names.

Four names begin with "ask":
- `ask_a_research_question`
- `ask_a_single_question`
- `ask_an_agent`
- `ask_questions`

Three more names contain "question":
- `check_question_status`
- `get_questions_data`
- `stop_question`

Two names contain "semantic_layer":
- `get_semantic_layer_entities`
- `search_semantic_layer`

The remaining seven are:
- `contextualize`
- `create_share_link`
- `data_collection_strategy`
- `list_agents`
- `logout`
- `run_sql_query`
- `wait_for_completion`